Creating a self-hosted environment and generating its environment key are only the first two setup steps in Claude Managed Agents. Because tool execution takes place on your infrastructure, running the worker that picks up work and executes tools is also your task. You can start it from code or from the command line. The SDK route is the primary one and uses `EnvironmentWorker.run()`, and the CLI route uses `ant beta:worker poll`.